After the self-hosted sandboxes quickstart for Claude Managed Agents (beta), you have one `ant` CLI worker polling continuously, with all sessions handled by that single process. No fresh sandbox is launched per session. Tool calls are executed by the very worker that claimed the session, and they share a working directory. The term for running sessions this way is in process.